Blank subject lines started appearing in an email-marketing tool after it switched to Claude Fable 5.2. No request fails. The tool allows only a tiny output limit, since a subject line is ten words, and its prompt tells the model not to deliberate.

The logged responses explain it: each holds a `thinking` block, no text, and `stop_reason: "max_tokens"`. Thinking tokens count toward `max_tokens`, so the model's reasoning used up the limit before any text was written. On Claude Fable 5.1, the prompt line usually prevented thinking, which let the small limit suffice. The same line doesn't keep Claude Fable 5.2 from thinking at `medium` effort and above.

Two remedies exist. The developer can raise `max_tokens` so that thinking and the subject line both fit, or pick a lower level for the effort parameter, which controls how deeply Claude Fable 5.2 thinks.